**Two timelines to track for Claude Sonnet 5.5**

Several dates are attached to Claude Sonnet 5.5, and they answer two separate questions: what the model knows, and how long it can be called.

The first timeline concerns knowledge. A reliable knowledge cutoff marks the date through which a Claude model's knowledge is at its most extensive and reliable. Claude Sonnet 5.5 has a reliable knowledge cutoff of June 2026, and its training data cutoff is June 2026 as well. A developer building a news-trivia app should note that this date is a few months earlier than the release date.

The second timeline concerns service. Release took place on September 28, 2026. The status is Active (legacy), so the model remains usable. Retirement will not come sooner than September 28, 2027, a date that is an earliest bound and not a scheduled shutdown.

Both timelines point toward Claude Sonnet 5.6, the current Sonnet model and the suggested migration target.

| Property | Claude Sonnet 5.5 | Claude Sonnet 5.6 |
| :-- | :-- | :-- |
| Reliable knowledge cutoff | June 2026 | October 2026 |
| Default effort (Claude API) | `high` | `medium` |
| Base price per million tokens | $2 input / $10 output | $2 input / $10 output |
| Context window | 1M tokens | 1M tokens |
| Max output | 128K tokens | 128K tokens |

Effort is the parameter that controls thinking depth, latency and cost. An application that never sets it runs at `high` before the move and at `medium` afterward.